`/context` is the Claude Code command that reports the state of the context, Claude's working memory for the session.

```
/context
```

Its output is a high-level overview with three parts: the size of the context, the categories that are taking up the most space, and a visual graphic showing the breakdown. Since the context window is finite, this report is a direct way to learn what is consuming it.